**Requiring an Anthropic sign-in for Claude Code**

An organization can require that Claude Code be used with a claude.ai login on Anthropic's API, or with an Enterprise Admin Console sign-in. The requirement has to be delivered in managed settings, because `~/.claude/settings.json`, `.claude/settings.json`, and `.claude/settings.local.json` fall outside its scope. The key that imposes it is `enforceAnthropicSignIn`.